**Claude Desktop bootstrap schemas, v1 and v2**

`bootstrap-config-v2.schema.json` and `bootstrap-config-v1.schema.json` are JSON Schemas listing every key that a bootstrap server, an organization's endpoint for per-user Claude Desktop configuration, can set. Version 2 is the recommended one and describes a nested response with a discriminated `inference` object. Version 1 describes a flat response with managed-configuration key names at the top level. Both sit under `/third-party/claude-desktop/schemas/`, are generated from the same definitions as the configuration reference, and are updated with each release. The app accepts either format.